**Q: I'm new to contributing to the Anthropic SDK for C#. I figured it would be helpful to check request values before sending them and fill in sensible defaults. Reviewers like that, don't they?**

Not in this repository. REVIEW.md, the code-review instructions in anthropics/anthropic-sdk-csharp, lists two related things that reviewers report as Important. The first is a client-side copy of validation that the API does. The second is code that validates, reorders, defaults or drops part of a request the caller built. Pre-checking values that the API already checks falls under the first item, and filling in defaults on the caller's request falls under the second, as would rearranging the request or removing a piece of it.